A sales representative wants to work from another city for a month and cannot find a single clear statement of the rules. Part of the policy is in an HR file he has never opened, and part was discussed over email.

Claude's enterprise search, which Anthropic announced on October 16, 2025, is built for questions like this. When a user asks a question, Claude can search across the company's connected data sources in one place, so the answer draws on the organization's collective knowledge and not just the user's own files. Anthropic's example matches the representative's case: ask Claude about the company's policy on remote work, and get one detailed report with information from HR documents in SharePoint, email discussions in Outlook and team guidelines from various sources. An admin must have set up enterprise search beforehand.